Someone who wants a local MCP (Model Context Protocol) server in Claude Desktop without editing JSON configuration files or handling dependencies can install it in one click from a package. These packages use the .mcpb file format and are called desktop extensions. They cover both installing and managing local servers, and the effort involved is comparable to installing an extension in a web browser.